A bakery chain's ordering assistant checks flour stock through one tool call per shop, across thirty shops. The developer wants Claude to make those calls from code, and asks whether doing so changes what Anthropic keeps.

It does. The feature is programmatic tool calling, used on `/v1/messages` in the Claude API with the `code_execution` tool. It is built on code execution containers, and its data is retained for up to 30 days. That storage makes it ineligible for zero data retention (Legacy ZDR and the beta EFS ZDR) and for HIPAA readiness.

An organization with either arrangement should not rely on the API to block the feature. Under ZDR, the data that programmatic tool calling handles falls outside the arrangement and follows the 30-day limit. Under HIPAA readiness, protected health information should not be sent through it.